# Design note: one event log for TypeScript Agent SDK hooks

**Goal.** Record session activity from many hook events in a single table, with one row format.

**Events to record.** From the SDK's `HookEvent` type we take three groups.

- Session, prompt and turn events: `SessionStart`, `SessionEnd`, `Setup`, `UserPromptSubmit`, `UserPromptExpansion`, `Stop`, `StopFailure`, `Interrupt`, `Notification`, `MessageDisplay`, together with `PreCompact`, `PostCompact`, `PreModelSwitch` and `PostModelSwitch`.
- Subagent, teammate, task and elicitation events: `SubagentStart`, `SubagentStop`, `TeammateIdle`, `TaskCreated`, `TaskCompleted`, `Elicitation`, `ElicitationResult`.
- Environment events: `ConfigChange`, `DirectoryAdded`, `WorktreeCreate`, `WorktreeRemove`, `InstructionsLoaded`, `CwdChanged`, `FileChanged`.

**Columns.** The row format comes from `BaseHookInput`, the base type that all hook inputs extend. Three strings are always there, so `session_id`, `transcript_path` and `cwd` become required columns. The remaining fields are optional and map to nullable columns: `prompt_id`, `permission_mode`, `model`, `agent_id`, `agent_type`, and two nested values.

```typescript
function toRow(input: BaseHookInput) {
  return {
    session: input.session_id,
    cwd: input.cwd,
    transcript: input.transcript_path,
    prompt: input.prompt_id ?? null,
    effort: input.effort?.level ?? null,
    window: input.context_window?.context_window_size ?? null,
  };
}
```

The sketch shows the two nested values: `effort` is an object with a `level` string, and `context_window` is an object with a numeric `context_window_size`.

**Joining with telemetry.** We join on `prompt_id`, a UUID that identifies the user prompt currently being processed and matches the `prompt.id` attribute on OpenTelemetry events. The join has two limits. Rows written before the first user input have no `prompt_id`, and the field requires Claude Code v2.1.196 or later.